**Self-hosted runner log warnings added in 2.1.352**

The Claude Code self-hosted runner gained four log warnings in version 2.1.352 (December 17, 2026). They covered a broken `managed-mcp.json`, invalid managed settings, an `mcpServers` entry in `settings.json`, and a host's MCP (Model Context Protocol) server that fails or needs a sign-in. The `mcpServers` warning exists because that key is ignored in `settings.json`.